The GitKraken plugin for Claude is used by asking questions. After installing it, a user asks Claude about their repositories and project management data. Its marketplace listing suggests five prompts to try:

- "Show me issues assigned to me"
- "Show me pull requests in progress"
- "Who last modified this file?"
- "Summarize recent commits on the main branch"
- "What's the status of my open pull requests across all repos?"